**Dedicated tool activation of Agent Skills**

Dedicated tool activation is a pattern in which an agent registers a tool, for example `activate_skill`, that accepts a skill name and returns that Agent Skill's content. It is required when the model can't read files directly. When the model does have file access, the tool is optional but still useful. The other model-driven pattern is file-read activation, where the model opens the skill's `SKILL.md` file with its standard file-read tool.